An instructional coach reviewing tiered science handouts wants to know two things: whether every group gets the same directions, and why the room to write looks different from page to page.

Both answers lie in how Anthropic's `k12-lesson-differentiation` skill treats `differentiation.json`, the file that holds a lesson's content. Everything in a document goes into its Claude Doc or onto its Design pages, the fixed printable pages on a Design canvas. Wording that documents share is used word for word.

Appearance is handled separately. The blocks in `differentiation.json` say what a thing is, not how it looks. A `workspace` block, for example, just means room to write. The skill therefore tells Claude to design each block in whatever way serves the page, which leaves the layout free while the content stays fixed.